**The Leadfeeder plugin for Claude: an overview**

Leadfeeder is a service that shows a business which companies are on its website and how well each one fits its ideal customer. The Leadfeeder plugin, listed on the Claude marketplace, brings that information into Claude so that visiting companies can be turned into sales pipeline without leaving the conversation. With it, a user can ask Claude to identify high-intent accounts, research buyers, find the right contacts, personalise outreach and add companies to lists.

The plugin has two kinds of parts. One is the Leadfeeder connector, which gives Claude access to the user's Leadfeeder data. The other is a set of six skills, each handling one stage of the work. According to the listing, they cover the path "from first signal to saved account":

| Skill | Identifier | Stage |
|---|---|---|
| Getting Started | `a-getting-started` | Runs a 30-second readiness check |
| Daily Visitor Brief | `daily-visitor-brief` | Surfaces the high-intent accounts on the site |
| Visitor Company Brief | `visitor-company-brief` | Researches a company that visited |
| Find My Buyer | `find-my-buyer` | Finds the right contacts at that company |
| Outreach Companion | `outreach-companion` | Helps personalise outreach |
| Add to Pipeline | `add-to-pipeline` | Adds companies to Leadfeeder lists |

Read from top to bottom, the table moves from checking the setup, through spotting and researching a visitor, to choosing people, preparing a message and saving the company in Leadfeeder.